# Reading the logs: four cache anomalies in a C# newsroom tool

A fact-checking tool written in C# calls the Claude API with prompt caching. It places explicit `cache_control` breakpoints after its tool definitions, its system prompt and its source documents. It logs `CacheCreationInputTokens` (tokens written) and `CacheReadInputTokens` (tokens reused). Go uses the same spelling, Java and PHP write `cacheCreationInputTokens` and `cacheReadInputTokens`, and the API itself returns `cache_creation_input_tokens` and `cache_read_input_tokens`.

**09:00. Twelve simultaneous checks, no reads.** The prefix was long enough, but all twelve requests left together. A cache entry isn't available until the first response starts. The remedy is to send one request, wait for its response, and then send the other eleven.

**09:40. No reads after a half-hour meeting.** The entry had expired. Its lifetime is 5 minutes unless the 1-hour duration is set, and the only supported type is `ephemeral`.

**10:15. Reads shrank to the size of the tool definitions.** An editor had switched web search on. That modifies the system prompt, which invalidates the system and messages caches while the tools cache holds. A switch between `speed: "fast"` and standard speed invalidates those same two levels.

**11:05. The same shrinkage, with web search untouched.** This time citations had been disabled for one story. Toggling citations in either direction also modifies the system prompt, with an identical result: tools valid, system and messages lost.

Citations and caching otherwise work together in this tool. Citation blocks are sub-content and can't be cached directly, so the breakpoint sits on the top-level document blocks that the citations draw from.